An accountant who receives a tax packet needs to know what is still outstanding: which W-9 forms have yet to be collected, which assumptions need verifying, which unresolved items in the books could change the figure, and which deadlines must be met. Claude gathers these four categories into a next-steps checklist at the end of the deliverable when it follows `tax-prep`, a skill in Anthropic's small-business plugin.